`MessageAccumulator.create()`, `accumulate` and `message()` are the three steps for collecting a stream in the Claude Java SDK. The first makes the accumulator, the second is attached with `.peek(accumulator::accumulate)` so it sees every event, and the third returns the finished `Message` after the stream has been consumed.

```java
MessageAccumulator accumulator = MessageAccumulator.create();
try (StreamResponse<RawMessageStreamEvent> streamResponse = client.messages().createStreaming(params)) {
    streamResponse.stream()
        .peek(accumulator::accumulate)
        .flatMap(event -> event.contentBlockDelta().stream())
        .flatMap(deltaEvent -> deltaEvent.delta().text().stream())
        .forEach(textDelta -> System.out.print(textDelta.text()));
}
Message message = accumulator.message();
```